The single-agent-loop skill's check-in before a paid run (Anthropic's anthropics/single-agent-loop-kit) states the run's size: how many conversations, an estimate of the tokens, and what that estimate is based on. In practice this stop is the baseline. Later check-ins, after the baseline and after each change, name the next change together with every eval run it needs and their estimates. A merge or an as-tool change needs one run, the new variant. A fold that produces a skill needs two: the new variant, and the with and without skill check on that domain's tasks.